**Delete Plugin**

Delete Plugin is the removal endpoint of the Claude platform's beta organization Plugins API:

```
DELETE /v1/organizations/plugins/{plugin_id}
```

It permanently deletes the Plugin along with every version it holds, exactly as when an administrator deletes it in claude.ai. The endpoint is not limited to organization-owned Plugins. The target may belong to the organization or to a member, and that includes a member who has since left the organization.